**Q: Could someone paste a whole working compaction call for `claude-opus-5-6` in C#, import included? I keep finding fragments.**

Compaction is a beta context-management feature of the Claude API, so the request is built from the beta namespace of the Anthropic C# SDK and sent through the beta client path:

```csharp
using Anthropic.Models.Beta.Messages;

var betaParams = new MessageCreateParams
{
    Model = "claude-opus-5-6",
    MaxTokens = 16000,
    Betas = ["compact-2026-01-12"],
    ContextManagement = new BetaContextManagementConfig
    {
        Edits = [new BetaCompact20260112Edit()],
    },
    Messages = messages,
};
BetaMessage resp = await client.Beta.Messages.Create(betaParams);
```

`client` is your `AnthropicClient`, and `messages` is your conversation history. The `MessageCreateParams` shown is the beta class, which has no prefix in Anthropic 13.1.0. If a compaction block comes back in `resp.Content`, keep its `Content` out of logs and screens, because it can hold secrets.